How many subagents should a developer expect per session? No single number applies, and Anthropic's own results span a wide range. Ready delegation appeared inside an agentic coding product with prompts that encourage handing work off. Very little appeared when tasks were short and the subagent tool was minimal. Both observations came from Claude Fable 5.2, whose delegation level depends on the surrounding harness and on the tasks it is given.